When a tool returns several retrieved passages to an agent in Claude's Managed Agents, each passage sent as a search result needs its own citation setting, switched on. The general search result schema treats that setting as optional, but Managed Agents requires it block by block. Add this fragment next to `type`, `source`, `title` and `content` in every `search_result` block:

```json
"citations": { "enabled": true }
```

The setting's full name is `citations.enabled`.